**Primary, background and text colors in the Canopy build plan**

The Canopy build plan in Anthropic's archived riv2025-long-horizon-coding-agent-demo repository sets four primary colors for the JIRA-like app Canopy. Forest Green #1B4332 is the main brand color and is used for the nav bar. Sage #52796F is the secondary color, Amber #D4A373 is the accent for CTAs (calls to action), active states and links, and Deep Teal #2D6A4F covers hover states. The page background is a warm off-white, #FAF9F6, rather than pure white, and primary text is charcoal #2D3748 rather than pure black. A dark theme uses page background #1A1F2E.